**Q: Why does the Zoom Meeting SDK bot need join retries at all? Would an RTMS bot need them too?**

The reason is owner presence. According to the Zoom plugin's Meeting SDK Bot (Linux) guide in anthropics/knowledge-work-plugins, a Meeting SDK bot joins with an OBF ("on behalf of") token and can join only when the owner, the holder of that token, is present in the meeting. A bot that arrives before the owner has to try again, so the guide lists retry logic as required.

An RTMS bot, the invisible read-only alternative, has no dependency on participants. The guide marks retry logic as not applicable for it, because an RTMS bot is webhook-based.